HHS OCR and Commerce's BIS are both listed as HTML pages in the Regulatory Source Catalog of the reg-feed-watcher skill (Anthropic's regulatory-legal plugin, URLs verified as of May 2026). For HHS OCR, which covers HIPAA enforcement, settlements and guidance, the catalog located no direct RSS, but the HHS-wide press-release feed at `hhs.gov/rss` covers OCR. For BIS, which covers export control updates, the Entity List and final rules, no public RSS was located; its cleanest list is the Federal Register notices index at `bis.gov/regulations/federal-register-notices`.